**Q: Claude Tag in Slack says our channel is shared with a workspace it "hasn't been added to." Who fixes that?**

A Slack org admin does. The full reply from Claude Tag reads: "This channel is shared with a workspace Claude hasn't been added to, so Claude can't check the channel for guests and can't respond here. A Slack org admin can add Claude to that workspace." It appears when the channel is shared with a workspace in your Enterprise Grid where the Claude app isn't installed, so Claude can't verify who the members are. Have the Slack org admin add the Claude app to that workspace. The membership check can run once every workspace sharing the channel has the app, so look for any others that are missing it.